# Questions and answers on the Zoom Contact Center lifecycle pattern

These answers follow the `build-zoom-contact-center-app` skill, the Zoom Contact Center reference in the partner-built Zoom plugin for Claude, published in the anthropics/knowledge-work-plugins repository.

**How many steps does the common lifecycle have?**
It has seven. An integration initializes platform context early, builds a channel item, gets the service or client instance, registers listeners or delegates, starts the flow, handles engagement state changes and context switching, and finally ends the flow and releases resources.

**When are listeners or delegates registered?**
Registration is step 4, and the skill places it before user interaction. It comes after the service or client instance is obtained and before the flow starts.

**What starts the flow?**
Step 5 lists `fetchUI`, `startVideo`, or the web SDK open/show path.

**What does cleanup involve?**
The last step combines ending the flow with releasing resources. The skill names `endChat` or `endVideo`, `logout`/`logoff`, and uninitialize/release.

**Does the skill address a video engagement that drops?**
It does for mobile. A rejoin flow for dropped video engagements on mobile is one of its high-level scenarios.

**Are campaigns and CRM integrations among the scenarios?**
Both appear. One scenario is campaign-driven channel selection, where the choices are chat, ZVA, video and scheduled callback. Another is a Smart Embed CRM softphone with postMessage event contracts.

**Where is more detail kept?**
The skill's quick links begin with `concepts/architecture-and-lifecycle.md`, followed by `scenarios/high-level-scenarios.md`.